**Getting out of commenting and closing the Claude artifact panel**

To finish commenting on a Claude Slides deck or a Claude Design design by keyboard, you first shut the comment box and then exit comment mode. Each step takes one press of Escape, and keyboard focus ends up on "Comment" in the panel's header. Another Escape isn't the way to shut the panel from there, because on a header button Escape acts on that button; it closes the panel only when focus is on the panel itself. Instead, keep tabbing through the header until you arrive at the "Close" button.